**Setting up a Claude Compliance API integration on Claude Enterprise**

A Claude Compliance API integration takes two steps for a Claude Enterprise customer. First, the organization's Primary Owner enables the Compliance API, which no other role can do, and an access key is then created. Owners can create keys limited to their own organization. Second, the customer connects its instance to a supported security platform. Setup guides are available for that connection step.